**Splitting a photo job by size as well as by count**

Volunteers have uploaded 60,000 leaf and flower photos to a plant identification app, and its Java developer wants Claude to describe each one in the background. She counted the requests and assumed that one submission would hold them all.

The Message Batches API, which processes Messages API requests asynchronously at 50% of standard prices, supports vision and fits this work. A single batch has two ceilings, however: up to 100,000 requests or 256 MB. Her 60,000 requests clear the first limit, but requests that carry image data may add up to more than 256 MB well before the count matters.

Her code should track both numbers while calling `.addRequest(...)` on the `BatchCreateParams` builder. When the next request would cross either limit, it submits the batch with `client.messages().batches().create(...)` and starts a new one.